**Q: `auto` or `dontAsk` for a cron job? Nobody will be there to click approve.**

Both Claude Agent SDK permission modes run without routine prompts, but they decide differently. `permission_mode="dontAsk"` never prompts and denies anything that was not pre-approved. The `auto` mode approves or denies each call with a model classifier at runtime.

The Claude Cookbook scheduled repository reviewer, a Python recipe for unattended read-only reviews, chooses `dontAsk` to keep its tool surface fixed to the allow rules, meaning the entries in `allowed_tools`. Choose the same mode when you want the job's permitted calls set in configuration ahead of time:

```python
options = ClaudeAgentOptions(
    tools=["Read", "Glob", "Grep"],
    allowed_tools=[f"Read(/{repo}/**)", "Glob", "Grep"],
    permission_mode="dontAsk",
)
```

Here `repo` is the repository's absolute path.